Three shop owners on the same street compare habits. The florist likes to send a link, the locksmith prints everything and marks it up, and the café owner pastes job ads into a hiring site. Each asks which delivery format to pick.

The document format file in Anthropic's Small Business plugin matches formats to habits like these. It makes the HTML artifact, a styled page in the conversation, the default, saying this is "what most owners want most of the time": easy to view, easy to share a link to, nothing to download. That suits the florist.

It describes Word (.docx) as for owners who print, email attachments or hand-edit before sending, which fits the locksmith. Plain markdown or text is for owners pasting content into their own tools, such as a job board, an ATS or a CMS. That is the café owner's case.